**`client.beta.skills` in the Anthropic TypeScript SDK**

`client.beta.skills` is the beta Skills resource of the Anthropic TypeScript SDK. `create` (POST /v1/skills) and `retrieve` (GET /v1/skills/{skill_id}) both return a `BetaSkill`. `list` (GET /v1/skills) returns a `BetaSkillsPageCursor`, and `delete` (DELETE /v1/skills/{skill_id}) returns a `BetaDeletedSkill`. There is no `update` method on this resource. `retrieve` and `delete` take a `skillID` first; `client` is the SDK client and `params` holds request parameters.

```ts
client.beta.skills.create({ ...params });            // -> BetaSkill
client.beta.skills.retrieve(skillID, { ...params }); // -> BetaSkill
client.beta.skills.list({ ...params });              // -> BetaSkillsPageCursor
client.beta.skills.delete(skillID, { ...params });   // -> BetaDeletedSkill
```